# Worked example: a correct mortgage answer with a rough tool trail

The Claude Cookbook recipe "Tool evaluation" (September 2025; Python, Anthropic SDK, model set to `claude-sonnet-4-6`) includes a sample report in which agents solved math tasks with an example `calculator` tool. This walkthrough follows one entry from top to bottom.

**The header fields.** Like every task entry, this one gives a Prompt, Ground Truth Response, Actual Response, Correct mark, Duration and Tool Calls before the agent's own Summary and Feedback. The prompt asked for the monthly payment on a $200,000 mortgage at 4.5% annual interest over 360 months, rounded to 2 decimal places. Expected and actual responses were both `1013.37`, and the task got ✅. It also took 19.65 seconds and 6 calculator calls.

**The Summary explains the six calls.** The agent started from the standard formula, written in its notes as:

```
P * (r * (1+r)^n) / ((1+r)^n - 1)
```

Sending it with `^` produced an error, because the tool follows Python and needs `**` for powers. The corrected expression gave 1,013.3706196517716. The agent then tried `round()`, `int()` and `math.floor()`, none of which the calculator supports. It finished the rounding manually and answered 1,013.37.

**The Feedback turns the failures into requests.** Among its five suggestions, the agent asked for better error messages, ones that explain the reason an operation failed and point to something that would work. It also asked for documentation of the exponentiation syntax.

A reader who checked only the Correct field would have seen a pass and missed both the operator error and the failed rounding attempts.